**Q: What kind of contributor does the MCP finance interest group actually want?**

The Financial Services Interest Group (FSIG) of the Model Context Protocol (MCP) community accepts anyone, but it especially welcomes contributors from regulated institutions. Two things make them valuable to the group: they can bring real-world deployment constraints, and they can help drive proposals forward. An engineer who has deployed MCP inside a regulated institution and can describe the constraints encountered fits that description well. This is a stated preference and doesn't restrict membership, so people from other backgrounds can attend and contribute too. Whatever your employer, leave out competitively sensitive or non-public business information such as pricing, margins or customer lists, which is out of scope under the MCP Antitrust Policy.